Budget approval at a car-rental platform covers roughly double the current spend on its large-codebase defect hunt, which uses Claude Opus 5.5. The developer wonders whether to make that model work harder or move to a stronger one at a middle setting.

Effort is the per-request setting that trades cost for intelligence, and Anthropic's defect-search benchmark on Claude Managed Agents measured this choice. Claude Fable 5.2 alone at `medium` effort reached a mean F1 score of 0.877 for $378 USD per run, in pre-release runs from November 2026.

Against Claude Opus 5.5 alone at `medium` (0.827, $200 USD), that was 5.0 points higher (95% interval 3.6 to 6.3) for 1.9 times the cost. Against Claude Opus 5.5 alone at `high` (0.850, $236 USD), it was 2.7 points higher (1.5 to 3.8) for 1.6 times the cost. Claude Fable 5.2 at `medium` fits the approved amount and deserves a trial on the platform's own code.